**Q: Our self-hosted Agent Proxy pod runs on AWS. Can it authenticate Claude Code sessions' calls as the pod itself, and what's the catch?**

It can. On AWS or Google Cloud, the self-hosted Agent Proxy (public beta) can sign requests or get tokens as the cloud identity of the machine or pod it runs on.

The catch is in what comes back. Calls that use the proxy's cloud identity can return secrets or credentials to the session. For that reason, keep secret stores and other risky hosts out of that identity's entry in the secrets file, the YAML file on the proxy's machine.